Release 0.16.x of self-hosted Claude Managed Agents, like earlier releases, can't always continue a session that a newer release served, so start a new session after rolling back to it. The old session's error tells you its fate. With `unknown_error`, it has ended for good. With `model_request_failed_error` on every turn, it can continue after your next upgrade. That error reads `The block is bound to a different conversation` on the Claude API and `the model request failed with status 400` on other providers.